`ant` is a CLI that doesn't sign requests for `bedrock-mantle`, the Amazon Bedrock endpoint that serves Claude through the Messages API at `/anthropic/v1/messages`. Call that endpoint with cURL, which signs through `--aws-sigv4`, or with the client SDK. The limit applies to that endpoint only: the `ant` CLI can call `bedrock-runtime`, Amazon Bedrock's other endpoint, which hosts the `InvokeModel` and `Converse` APIs.